**`response_mode=query` and the Claude apps gateway callback**

`response_mode=query` is the response mode that Claude apps gateway requests from your identity provider (IdP) for returning the authorization code, and the IdP needs to honor it. An IdP that answers with `response_mode=form_post` auto-submits the code as a cross-origin POST to `/oauth/callback`. Sign-in then completes at the IdP but the callback fails, with a Content Security Policy (CSP) error in Chrome or "this sign-in link has expired" in Safari.